**How to back up Claude Desktop on 3P user data on Windows**

Claude Desktop on third-party (3P) keeps each user's data in folders inside that user's Windows profile. Take a precautionary copy of them before you change the app's package on a device, for example when you swap the standard package for the offline one.

**1. Confirm that the app is closed.** Open an elevated Windows PowerShell session and run:

```powershell
Get-Process -Name claude -ErrorAction SilentlyContinue
```

Start copying only when the command lists nothing.

**2. Copy two folders for every user of the device.** Either one can hold the user's conversations and settings. Copy each folder where it exists:

* `C:\Users\<user>\AppData\Local\Claude-3p`
* `C:\Users\<user>\AppData\Local\Packages\Claude_pzs8sxrjxfjjc\LocalCache`

**3. Use a suitable tool and enough storage.** The copy tool has to support paths longer than 260 characters. Plan the destination for large folders, since each one can be 10 GB or more. When the tool finishes, check that it copied every file.

**4. Note which profiles are missing.** A profile that you can't reach isn't in the backup. One example is a profile in a container that isn't attached.

**5. Protect the copy.** Full conversations and sign-ins are in the backup. Encrypt it, restrict access to it, and delete it once you no longer need it.

If you have to restore a user's data from the backup, contact your Anthropic representative.